To act on a tool request from Claude, application code needs to know that a call is wanted, which tool to run, what arguments to pass and how to identify the call afterward. The Claude API supplies all of this in the response. The tool name, the arguments (`input`, a structured value) and a unique `id` sit together in a content block of type `tool_use`; the Python SDK exposes them as `block.name`, `block.input` and `block.id`. The signal that such a call is pending is a `stop_reason` equal to `"tool_use"`.